A developer is wiring a live price feed into a grocery comparison app built on the Claude API. Her draft summary of the lookup reads "Searches product data", and she wonders whether that is enough. It says what the function does but gives no hint about the moment to use it.

The `description` field of a user-defined tool is what Claude uses to decide when to call that tool. It should be detailed, and it should be prescriptive about when to call, in the style of "Call this when the user asks about current prices or recent events". Her revised definition:

```json
{
  "name": "search_database",
  "description": "Searches live grocery product data. Call this when the user asks about current prices.",
  "input_schema": {
    "type": "object",
    "properties": {
      "query": {"type": "string", "description": "Product to look up"}
    },
    "required": ["query"]
  }
}
```

The description now states both the purpose and the occasion.